**One Bundle out of forty refuses my instruction update, and it happens to be the one our on-call team relies on. Coincidence?**

Check the error code. If it's `bundle_on_call`, the Bundle belongs to your organization's on-call setup, and that Bundle has to be changed in claude.ai. The Claude Tag API answers with status `400` and this message:

```text
bundle_id: the on-call bundle is edited in claude.ai
```

Rewording the instructions won't get the request accepted, because the API refuses even a request that would change nothing. Leave this Bundle out of your batch and edit its instructions in claude.ai. The Claude Tag API is a beta that's open to Claude Enterprise organizations only.